A team lead at a digital agency is writing an internal cheat sheet for a search plugin that her account managers will use in Claude. She has sorted most of its tools by prefix, and a handful fit none of her three groups.

The plugin is Botify MCP, from the Claude marketplace on claude.com, and it lists 24 tools. Seven begin with `google_`, five with `html_` and four with `batch_`. The remaining eight are:

```
action_board
agentic_catalog_sources
ai_gateway
ai_visibility_campaigns_list
botify_config
calculator
get_credit_usage
knowledge
```

With these eight under a fourth heading, her sheet accounts for every listed tool. Botify MCP's listing gives the names without individual descriptions, so she copies them exactly, underscores included, and links to https://claude.com/marketplace/plugins/botify-mcp for the full list.